Path traversal through a settings value can be caught by looking for `..` anywhere in the path. When a Claude Code plugin's settings include a file path, read into `FILE_PATH`, the test looks like this:

```bash
if [[ "$FILE_PATH" == *".."* ]]; then
  echo "⚠️  Invalid path in settings (path traversal)" >&2
  exit 2
fi
```

A match sends a warning to stderr and ends the script with exit code 2. The check is the "Validate File Paths" example from the plugin-settings skill, which ships in the plugin-dev plugin of anthropics/claude-plugins-official.